# Walkthrough: following one project document through four Compliance API calls

An administrator finds an old `claude_proj_doc_...` ID in a spreadsheet and wants to learn what became of it. The prefix marks a text project document in the Claude Compliance API.

**First call: read it.** The document content endpoint returns a 404, and the metadata endpoint would give the same body:

```json
{
  "error": {
    "type": "not_found_error",
    "message": "No project document found with the provided id."
  }
}
```

The ID either does not exist or was deleted. This error belongs to text documents only and does not apply to project files.

**Second call: list what the project holds now.** `GET /v1/compliance/apps/projects/{project_id}/attachments` succeeds, and the document is not among the current attachments. That absence means it was deleted.

**Third call: look up its history.** In the Activity Feed, the `claude_project_document_uploaded` record supplies the uploader, the upload time, and the destination project. The administrator also wanted the title, but the record does not include the document's name.

**Fourth call: a redundant delete.** An old cleanup script later sends this request for the same ID:

```text
DELETE /v1/compliance/apps/projects/documents/{document_id}
```

It also fails with 404, in different words: `No project document found with the provided id, or it has already been deleted.` Deleting a missing project has its own wording too. `DELETE /v1/compliance/apps/projects/{project_id}` returns `No project found with provided id, or it has already been deleted.` A log search for the exact read-endpoint message, final period included, would match neither delete response.